**We use Claude Enterprise and also build on Claude Platform. Is there one agent to install so a private network can attach to an MCP tunnel, and does one guide cover both products?**

On Claude Platform you run two containers, together called the tunnel stack, inside the private network. One is cloudflared, Cloudflare's open-source tunnel connector, which makes the outbound connections. The other is the proxy, Anthropic's routing component, which sends each request to the right MCP server.

The feature is in research preview on Claude Platform, so request access first at https://claude.com/form/mcp-tunnels. The guides are not shared: MCP tunnels in Claude Enterprise have their own documentation, which is the one to follow for that product.